How much of the CRM or inbox can Claude reach after a salesperson connects it? The answer is whatever that salesperson can reach. Claude operates in every connected tool through the account of the person who connected it, so its access equals theirs. This applies to each connector, meaning each link between Claude and a tool like a calendar, email service, or CRM.